**What platform.claude.com/settings/general is used for**

A user looking for where to change the Claude Console's color mode should head to platform.claude.com/settings/general once logged in to their Console account. That address is the Console's general settings page. The control for color mode on it, with its choices of System, Light, and Dark, is listed under the name Appearance.